**HTTP API, MCP server, or personal connector?**

When Claude reads a PagerDuty incident from a Claude Tag channel, the request goes to PagerDuty's HTTP API. No MCP server does this job, and a member's personal claude.ai connector is a different thing from the connection in use. The piece that makes those HTTP API calls is the PagerDuty connector, which an admin adds on the **Claude's connectors** tab with an API key meant for Claude.